A developer maintaining a recipe app keeps model names, token ceilings and prices in a spreadsheet copied from old chat messages. She is moving the app's meal planner to Claude Sonnet 5.6 and no longer trusts those numbers.

The place to check is the Claude Sonnet 5.6 overview page on Claude Platform:

```text
https://platform.claude.com/docs/en/models/sonnet-5-6/overview
```

It documents three things her spreadsheet tries to track: the model IDs (the strings that name the model in a request), the limits, and the prices. She can refresh each column from that page before editing her Messages API code.

Updating the model ID comes first on the migration checklist for Claude Sonnet 5.6. That step also includes confirming that her platform, deployment, region, SDK and any gateway support the new ID.